**Calling Claude inside a stream lambda: do I need an exception wrapper?**

*With most I/O libraries, I have to wrap calls in a helper because `map()` won't accept checked exceptions. I assume the Anthropic Java SDK is the same.*

No wrapper is needed for the API call. When a request fails, the Anthropic Java SDK throws an unchecked exception, so the call compiles inside a lambda, and the enclosing method needs no `throws` clause. All of these exceptions are subclasses of `AnthropicException`, whether the cause is a connection failure or an error response from the Claude API. Since the compiler won't prompt you, add the handler yourself:

```java
try {
    List<Message> replies = allParams.stream()
        .map(p -> client.messages().create(p))
        .toList();
} catch (AnthropicException e) {
    IO.println("A request failed");
}
```

The variable `allParams` is a list of `MessageCreateParams`, and `client` is an `AnthropicClient`.